# Worked Example: Two Linear Workspaces, One Bridge

A developer wants to run Anthropic's Linear × Claude Managed Agents example, a bridge between Linear and Anthropic's hosted runtime for stateful, tool-using agents. She has two Linear workspaces, called A and B here, and wants the agent installed in both.

**Finding the code.** She opens `managed_agents/linear` in anthropics/claude-cookbooks and finds a notice that the example has moved. It is now at `managed-agents/linear` in anthropics/claude-quickstarts, the Claude Quickstarts repository. The notice explains that the example is a runnable app and not a notebook. Apps of that kind belong in claude-quickstarts, while notebook demos stay in claude-cookbooks.

**Creating the agent.** She remembers `bun run setup` from the old version, but that command was removed. In the quickstarts version the agent and environment are defined in `agents/linear-assistant/*.yaml`, and she creates them with the setup script and the `ant` CLI:

```
./agents/setup.sh
```

**First install.** She installs the agent in workspace A. As the first Linear workspace to install it, A now owns the bridge.

**Second install.** Her attempt from workspace B is refused. Under the old cookbooks version it would have gone through, since that version let any workspace that could reach the server install the agent. The quickstarts version turns away every workspace other than the owner unless it has been listed in `LINEAR_ALLOWED_ORG_IDS`.

**The fix.** She lists workspace B in `LINEAR_ALLOWED_ORG_IDS`, which is the condition for accepting an install from a workspace that does not own the bridge. Had she installed in B first, B would have been the owner and A the workspace needing to be listed.